A study-guide startup runs hundreds of analysis prompts against the same long novel in one overnight bulk job. Every request repeats the entire book, and the developer wonders whether that shared text can be reused.

Prompt caching, which marks repeated prompt content for reuse, works inside the Message Batches API, Claude's asynchronous bulk processing. In the Anthropic Python SDK, he builds one `system` list and puts `cache_control` on the block holding the book:

```python
shared_system = [
    {"type": "text", "text": "You are a literary analyst."},
    {
        "type": "text",
        "text": large_document_text,
        "cache_control": {"type": "ephemeral"}
    }
]
```

Each request in the batch then receives that same list:

```python
params = MessageCreateParamsNonStreaming(
    model="claude-opus-5-6",
    max_tokens=16000,
    system=shared_system,
    messages=[{"role": "user", "content": question}]
)
```

The short role instruction comes first, and the large text block carries `{"type": "ephemeral"}`. Passing `system=shared_system` everywhere keeps the novel identical across the batch.